The Slack × Claude Managed Agents quickstart in anthropics/claude-quickstarts can be set up by hand with four commands:

```bash
ant auth login
ant apply agents environments
cp .env.example .env
bun run dev
```

The first step, which handles Anthropic auth, can be replaced with `export ANTHROPIC_API_KEY`. The second creates the agent and its environment. After copying the env file, the developer follows the local dev checklist in `skill.md` for the Slack and webhook halves.